When the Claude API streams a response, a client needs to know which content block each incoming piece of text, called a text delta, belongs to so that it updates the right block. The field that supplies this is `index`. A reference answer in the Claude Cookbook's guide to retrieval augmented generation (RAG), dated July 2, 2024, explained that `index` points to the specific content block and is used to track and update that block's content.